Sofia, a QA lead, inherited a long set of agent instructions for writing test plans. She suspects half of it is padding but has no rule for deciding which lines stay.

The instructions are an Agent Skill, a `SKILL.md` file that loads into the agent's context window when the skill activates, and there is a simple test for each piece of its content: "Would the agent get this wrong without this instruction?" If the answer is no, she cuts the line. If she is unsure, she tests it instead of guessing. The same question applies to the skill as a whole. If the agent already handles the entire task well without the skill, the skill may not be adding value, so Sofia should also check how the agent does on test plans when the skill is absent.